**The mandatory statistical summary for peer companies**

Max, 75th percentile, median, 25th percentile and min make up the statistical summary that a comparable companies analysis is required to include. That analysis draws on 5-10 peers, records the reason each one was picked, ties any valuation premium or discount to specific factors, and notes the dates of its properly sourced data. The list of requirements is the "Comparables Quality Checks" in Task 3 of initiating-coverage, an equity-research skill in anthropics/financial-services, and the statistical summary is the item it labels mandatory.